**Q: Some transcripts on our machines are older than `cleanupPeriodDays`, yet Claude Code's telemetry reports `files_past_cutoff` as zero. Where would those show up?**

One place to look is `transcripts_exempted_desktop` on the same `claude_code.retention_sweep` OpenTelemetry event. It counts transcripts that are past the retention period but that the cleanup sweep kept under the Claude Desktop and Cowork rule. These exempted transcripts are left out of `files_past_cutoff`, the attribute for overdue files the sweep failed to delete, so a zero there can sit next to a nonzero exemption count.

Mind the versions: the event has required Claude Code v2.1.227 or later, while the `transcripts_exempted_desktop` attribute needs v2.1.248 or later.